**`allowUnixSockets` in the TypeScript Agent SDK**

`allowUnixSockets` is a macOS-only field of `SandboxNetworkConfig`, the type under `sandbox.network` in the TypeScript Agent SDK. It lists Unix socket paths that processes can access, and its default is `[]`.

```typescript
allowUnixSockets?: string[];
```

The option can grant access to system services that reach outside the sandbox. Allowing `/var/run/docker.sock`, for example, effectively grants full host system access through the Docker API and bypasses sandbox isolation. Allow only sockets that are strictly necessary, and understand the security implications of each one.